The `build-mcp-server` skill, part of the mcp-server-dev plugin, tells Claude to defer to a user's existing preference when picking a framework: if the user already has a language or stack in mind, Claude should go with it. The skill's reason is that its two recommended frameworks, the official TypeScript SDK (`@modelcontextprotocol/sdk`) and FastMCP 3.x (`fastmcp`), produce identical Model Context Protocol wire protocol.